**Required parts of an agent `description`**

The `description` frontmatter field of a Claude Code plugin agent must include three things, according to the plugin-dev agent-development skill. The first is the triggering conditions, opening with "Use this agent when...". The second is a short prose summary of the typical trigger scenarios. The third is a pointer to a "When to invoke" section in the agent body, where the detailed worked scenarios are kept.

```
Use this agent when [conditions]. Typical triggers include [scenario 1 in prose], [scenario 2 in prose], and [scenario 3 in prose]. See "When to invoke" in the agent body for worked scenarios.
```